"Can I ask the server for the words I missed?" asks a developer whose tabletop role-playing app narrates dungeon scenes as they are written. Players often refresh the browser mid-scene, and she has sketched a catch-up call that would fetch the skipped fragments.

No such call exists in Claude Managed Agents (beta, header `managed-agents-2026-04-01`). Event deltas, the incremental text previews requested with the `event_deltas[]` query parameter, go only to the stream connection that opted in, and only while that connection stays open. Reconnecting does not replay them, and missed ones cannot be re-requested. The rule is identical for the session-level stream (`GET /v1/sessions/{session_id}/events/stream`) and for each session thread stream (`GET /v1/sessions/{session_id}/threads/{thread_id}/stream`).

After a refresh, her app should drop the partial narration and show the scene from the buffered `agent.message` event, which carries the complete text and is the authoritative record.